**Requirements for Anthropic's PDF Viewer plugin?**

There are two. The PDF Viewer plugin from the anthropics/knowledge-work-plugins repository needs Node.js 18 or later, which its README writes as `Node.js >= 18`. It also needs internet access for remote PDFs, such as papers from arXiv. The plugin's PDF server, `@modelcontextprotocol/server-pdf`, is a local MCP server that runs on your machine via `npx` and starts automatically when the plugin loads, so API keys and remote services are not among the requirements.